**I've been adding `anthropic-beta: ce-plugins-2026-09-01` to my plugin archive downloads because I thought it was mandatory. Can I drop it?**

You can. The Download Plugin Version Archive endpoint of Anthropic's Plugins API (Claude Enterprise organizations only) accepts the `anthropic-beta: ce-plugins-2026-09-01` header but does not require it. If you leave it out, the request must send the `anthropic-version` header instead. This call works without the beta header:

```bash
curl https://api.anthropic.com/v1/organizations/plugins/$PLUGIN_ID/versions/$VERSION/content \
    -H 'anthropic-version: 2026-10-21' \
    -H "Authorization: Bearer $ANTHROPIC_API_KEY"
```

Keeping the beta header on your existing requests is also fine, since the endpoint still accepts it.